**Q: I always turned thinking off with `"disabled"`. Is that still the move on Claude Sonnet 5.5, and can I combine it with `max` effort?**

No on both counts. On Claude Sonnet 5.5, the thinking type that makes the model respond without thinking first is `"between_tools"`, not `"disabled"`. It works only when effort (`output_config.effort`, which controls token spending) is `low`, `medium` or `high`. In Python:

```python
client = anthropic.Anthropic()

response = client.messages.create(
    model="claude-sonnet-5-5",
    max_tokens=4096,
    thinking={"type": "between_tools"},
    output_config={"effort": "medium"},
    messages=[{"role": "user", "content": "Suggest a name for a hiking app"}],
)
```

Pairing `between_tools` with `xhigh` or `max` returns a 400 error. At those two levels, use adaptive thinking, which is the default on Claude Sonnet 5.5.